In Anthropic's Small Business plugin, the `lead-triage` skill caps the next steps Claude may suggest at the end of a run. Beyond the main suggestion, usually `/call-list`, up to two others are allowed when they fit: "write this outreach" (`outreach-composer`) or "update the CRM" (`crm-autopilot`). The skill tells Claude never to offer more than three in total and never to re-offer something the owner already declined in that session.